**Design note: tool choices for an internal engineering assistant on the Claude API**

The assistant takes plain-language requests such as "find the failing deploy and fix the config file." Those requests have to be fulfilled by systems we already operate: a deploy database, an internal API and a filesystem. Tool use is what links a natural-language request to systems of that kind, so the design question is which of the three tool approaches handles each job.

**Deploy database and internal API: user-defined client tools.** This is proprietary data and custom logic. We write the schemas, our service executes every call, and our service runs the agentic loop of request, execution and returned result. The deploy records are specific to our system, so the model has no way to know them unless a tool retrieves them.

**Shell commands and file edits: Anthropic-schema client tools.** For standard development operations (bash, file editing, desktop control and browser control), Anthropic publishes the schema. We adopt `bash` and `text_editor` and do not invent equivalents, because these schemas are trained-in and Claude calls them reliably for that reason. Execution is still ours: the command runs in our environment, and we send back the `tool_result`.

**Looking things up on the web: server-executed tools.** Web search, web fetch and the code sandbox run on Anthropic's side. We enable `web_search` in the request and read what comes back.

| Job | Approach | Who executes |
| --- | --- | --- |
| Query deploy records | User-defined | Our service |
| Edit config, run shell | Anthropic-schema | Our service |
| Search the web | Server-executed | Anthropic |